# Worked example: a launch follow-up in Claude Cowork

Priya wants Claude to gather what her team said about a product launch and follow up with a customer. The information sits in Slack and Gmail, so she uses connectors, which are how Claude in Cowork reaches into the apps where work already happens: email, calendar, team messaging, CRM and cloud storage.

**Choosing connectors for the task.** Priya set hers up once, earlier. Like most users, she began with email and calendar (Gmail in her case, though Outlook via M365 is the other option) and messaging (Slack, with Teams via M365 as the alternative). For this task she opens the + menu in the message box, turns Slack and Gmail on, and toggles off the ones she doesn't need.

**Writing the prompt.** With the connectors on, she refers to them in ordinary language, and Claude knows where to look:

```
Check what the team said in Slack about the launch. Then find the
customer follow-up email from last quarter, write a new follow-up,
and send it.
```

The messaging connector handles searching channel history and synthesizing the discussion. The email connector handles finding the past thread and drafting the follow-up.

**Approving the send.** Priya is in the default permission mode, "Ask before acting". Sending an email touches the outside world, so Claude pauses for her okay first, as it would before posting a message or sharing a file. In the other mode, "Act without asking", Claude would have sent it with no pause, which is why that mode is only for tools and tasks she trusts.